**Two tempting policy edits, one right and one wrong**

Faced with a failed attach of a customer-managed encryption key (CMEK) on Claude Platform on AWS, you might loosen the key policy's conditions. Removing the account-based condition is correct: Anthropic sends only the source ARN when calling your key, so neither service principal statement may contain `aws:SourceAccount`. Removing the ARN-based condition is not allowed. For a policy with no list of workspaces, the fix is to make that condition match this workspace's ARN. Its name is `aws:SourceArn`, and it must remain in the policy.